**Q: I'm building a Zoom whiteboard export flow: start the export, check on it, download the result. I figured `whiteboard_export:write` would handle all three steps. Will it?**

No, it is tied only to the first step. According to the classic OAuth scopes reference in the partner-built Zoom plugin for Claude (anthropics/knowledge-work-plugins repository), Create whiteboard export is the one API associated with `whiteboard_export:write`, which creates the user's own export data. The same API is associated with `whiteboard_export:write:admin`, which creates the account's export data.

Your other two steps fall under a different pair of scopes. Get whiteboard export generation status and Download whiteboard export are both listed under `whiteboard_content:read` and `whiteboard_content:read:admin`. The whole flow therefore involves one export scope and one content scope.